An `AGENTS.md` that Claude Code reads as project instructions (v2.1.277 or later) gets three kinds of handling. Its `@path` imports, which pull in other files, are expanded. Patterns in the `claudeMdExcludes` setting, which skips instruction files by path or glob, apply to it. Subagents that start without project instructions start without these files as well. Three similarly named locations are never read: `AGENTS.local.md`, `AGENTS.override.md`, and anything under a `.agents/` directory.